**The user already clicked "approve" on the script the model wrote. That covers every MCP tool call inside it, right?**

It doesn't. In MCP programmatic tool calling, where model-written code calls tools from a sandbox, approval of the script is not blanket approval for all the tool calls it makes at runtime. The broker that relays those calls still counts as the MCP host for spec purposes. It should apply the same human-in-the-loop confirmation policy to calls from the sandbox that it applies to direct tool calls.

So if a tool needs the user's confirmation when the model calls it directly, that policy also holds when a script calls it. A host may grant categorical approval for a tool instead of prompting each time, but each call is still evaluated against that grant.